**The `/doctor` command in Claude Code, July and August 2025**

The `/doctor` command in Claude Code gained the ability to help identify and fix invalid settings files in version 1.0.51, released on July 11, 2025. It was enhanced again in version 1.0.68 on August 4, 2025, which added CLAUDE.md and MCP tool context so that users could do self-serve debugging.

```text
/doctor
```